**Q: My inventory job loops over every workspace, including the default one, and lists Claude API keys for each through the Admin API. A few keys I know exist never turn up. Shouldn't they fall under the default workspace?**

Those may be organization-scoped keys, which can work in several workspaces. The Claude Admin API doesn't return such a key under any `workspace_id` filter, and filtering by the default workspace's ID returns only keys scoped to the default workspace. Leave the filter out, as in this Python SDK call:

```python
import anthropic

client = anthropic.Anthropic()

for api_key in client.organization.api_keys.list(limit=10):
    print(f"{api_key.id}: {api_key.name} ({api_key.status})")
```

Without `workspace_id`, the list includes every Developer API key that your credential can list, organization-scoped ones among them.